**Is it safer to over-explain in an Agent Skill, just in case Claude doesn't know something?**

*Better too much than too little, I thought.*

The recommended starting point is the reverse: assume by default that Claude is already very smart, and add only context that Claude doesn't already have. Extra explanation has a price, since a loaded `SKILL.md` shares the context window with the conversation history and other context.

Put each piece of information through three questions:

1. Does Claude really need this explanation?
2. Can I assume Claude has this information?
3. Does this paragraph justify its token cost?

A paragraph defining the PDF format, for instance, can go, because a Skill can assume that Claude has information about PDFs and how libraries work.